**Messaging one teammate from the main terminal**

Suppose a Claude Code agent team is running entirely in one terminal and you want to give a single teammate an instruction without going through the lead session. Move to that teammate with the up or down arrow, press Enter to view it, then type your message. These keys work in the agent panel, and the one-terminal layout is the in-process display mode of the experimental agent teams feature.